**My Claude Code plugin connects to a remote MCP server. I've assumed I should stick to encrypted URLs and leave certificate checking on. Is that what the plugin-dev guidance says?**

Yes, that matches it. Under network security, the server types reference in the plugin-dev toolkit's mcp-integration skill says to always use HTTPS or WSS (secure WebSocket), to validate SSL certificates and not to skip certificate verification. It adds a fourth item that your list leaves out, which is to use secure token storage. For a WebSocket server, the encrypted form is a `wss://` URL, as in this configuration from the same reference:

```json
{
  "realtime": {
    "type": "ws",
    "url": "wss://mcp.example.com/ws"
  }
}
```